CLAFTS (Claude Drafts), Jared Sires's Gmail tool for drafting customer replies, spread quickly at Anthropic. Within 24 hours of his sharing it in Slack, others in the sales organization had started using it with similar results. John Albert, a BDR (business development representative) who regularly worked past midnight emailing customers, helped co-build it. According to Anthropic's June 5, 2026 article, the rest of the business development team came on board once they saw their teammate getting hours back each day.